**Switching on advisor `caching` at turn six: harmless?**

*It's just a cost toggle, so I assume it can't affect the conversation. The history has thinking blocks, if that's relevant.*

It is relevant. For Claude's advisor tool (beta, Messages API), changing `caching`, `model`, `max_uses` or `max_tokens`, or removing the tool, counts as an edit to `tools`. Such an edit invalidates the thinking blocks already in the history, and if the executor model runs the prefix check, the request can return a 400 error.

To proceed, set `thinking.block_binding.prefix_mismatch_behavior` to `"drop_block"` on that request and on every later one in the conversation. The API then drops those thinking blocks. The setting is in beta with its own header, so a Python SDK call sends both:

```python
betas=["advisor-tool-2026-03-01", "thinking-binding-controls-2026-08-01"]
```